# Decision Guide: What May Appear on an Anonymous Teaser

A teaser drafted with the `teaser` skill, part of the Investment Banking plugin in Anthropic's anthropics/financial-services repository, summarizes a company for a sell-side M&A process without revealing which company it is. Its role is to test buyer interest before a non-disclosure agreement (NDA) is executed. The skill's anonymization check guards against identifying the company by accident, and the questions below apply it.

**Is the item a company, brand or product name?** Leave it out. The header uses a deal code name in the form "Project [Name]", along with a sector descriptor (the skill's example is "Leading Specialty Industrial Services Platform") and the label "Confidential — For Discussion Purposes Only".

**Is it a city?** Replace it with a region, such as "Southeast US" or "Midwest". The two-to-three-sentence company description already follows this rule by keeping geography at region level.

**Does it name a customer or partner?** Remove the name.

**Is it a logo, a screenshot or other identifiable imagery?** It does not belong on the page.

**Is it the employee count?** This rule is conditional: the count is dropped if it is too distinctive.

**Is it an exact revenue figure?** Here the condition is sector size. If the sector is small, revenue is shown as a range.

**Is it a statement of what the company does or where it ranks?** It can stay, in unnamed form. The company description conveys market position with phrases such as "a leading provider of..." or "a top-3 player in...".